# Worked example: finding the endpoint for one day of chat project activity

Suppose a developer is asked, "What activity did each of our chat projects have on a particular day?" The Claude API has a beta organization analytics endpoint that matches this question, and the match can be checked one requirement at a time.

1. **The answer must be split by project.** Get Chat Project Usage, listed on the "Apps" page of the beta organization analytics reference, returns per-project activity.

2. **The answer must cover a specific date.** The endpoint reports activity for a given day, which is the period the question names.

3. **The request needs a method and a path.** The developer sends a GET request to `/v1/organizations/analytics/apps/chat/projects`. Read from left to right, the segments after `v1` narrow from `organizations` to `analytics`, then to `apps`, `chat` and finally `projects`.

4. **The code must handle more than one page.** Get Chat Project Usage uses cursor-based pagination, a scheme in which results arrive in pages and a position marker called a cursor lets the client pick up at the next page. The developer therefore should not assume that the first response holds every project for the day.

The resulting call, written as method and path, is:

```
GET /v1/organizations/analytics/apps/chat/projects
```